While designing his own agent, a developer wants to know precisely what a model is told about the actions it can take on a screen. He would like to read the wording and the parameter definitions himself instead of guessing at them.

The computer-use-best-practices quickstart in Anthropic's anthropics/claude-quickstarts repository defines its tools explicitly. Every computer-use and browser-use tool that the model sees is fully specified in one directory, `computer_use/tools/`. Opening the files there shows the exact name, description and JSON schema that go into the API call for each tool. Because the project is a reference implementation meant to be read and modified, the developer can study those definitions and change them for his own use case.